**My subagent definition has `background: true` and runs fine from the main conversation, but it errors when a teammate spawns it. Why?**

In Claude Code's experimental agent teams, an in-process teammate's own subagents (helper agents it delegates to) run in the foreground, because a teammate's background work can't outlive the lead's process. Claude Code returns an error when a teammate spawns a subagent whose definition sets `background: true`. A teammate's `run_in_background: true` request fails as well, either with an error or by silently running in the foreground, so the absence of an error doesn't prove it ran in the background. Subagents launched from the main conversation are different: they follow the background default.